Hooks, topics, formats and calls to action are four aspects of Threads content that can be put to a test. To design a bounded organic test on Threads for any of them, Automations.app's plugin in the Claude marketplace, Threads Insights - Automations.app, supplies a dedicated skill. It appears in the plugin's list of six skills as `threads-content-experiments`.